Picture a voice assistant whose shared request helper always turns streaming on. If its startup routine pre-warms the Claude API prompt cache through that helper, the call fails with an `invalid_request_error`. The failure comes from two values in the same request: `max_tokens: 0`, which makes the API write the cache and return no content, and `stream: true`. The Claude API does not allow that pair, so the pre-warm needs a path that leaves `stream: true` out.